**Choosing where the review crew runs: a decision guide**

The pull request review crew (pr-review-crew in anthropics/claude-quickstarts) is a set of Claude agents that find, prove and fix bugs in a pull request. Its README describes two ways to use Claude Managed Agents with it, and they differ in where the tools run.

*If you want the same crew with the model loop on Claude Managed Agents,* set `CREW_RUNTIME=managed`. This option is an adapter, written in `managed.py` and `managed_tools.py`. Every tool still runs in your own job, so you need the same setup as the default runtime. The README also has you install `ripgrep`, which the adapter's search tools use.

*If you want each step's tools to run in the cloud sandbox,* the adapter doesn't give you that. The README sends you to a notebook in anthropics/claude-cookbooks, "Unblocking Code Review with Claude Managed Agents" (`managed_agents/CMA_review_pull_requests.ipynb`), which builds the same steps natively on Managed Agents.

*If you want to see find, prove and fix on the demo pull request,* open the other claude-cookbooks notebook, "Unblocking Code Review with the Claude Agent SDK" (`claude_agent_sdk/pr_review_crew/pr_review_crew.ipynb`). The demo is a small shop and a pull request that adds a button to quote postage.

| Managed Agents option | Where tools run | Where to find it |
| :- | :- | :- |
| Adapter | Your own job | `CREW_RUNTIME=managed` |
| Native build | The cloud sandbox | `managed_agents/CMA_review_pull_requests.ipynb` |